**`parentSettingsBehavior` for a remote machine's first managed settings**

`parentSettingsBehavior` set to `"merge"` keeps limits from Claude Desktop's own policies in effect in SSH sessions. Include it when adding managed settings to a remote machine that has no managed settings file or MDM policy yet:

```json
{
  "parentSettingsBehavior": "merge"
}
```

Without it, limits that come from Desktop's policies can stop applying in Claude Code. Organizations that also deliver server-managed settings should note that Claude Code reads `parentSettingsBehavior` from those settings alone in sessions that they govern.